While clearing out finished work, Andre, a mobile developer, removed a Claude Code background session with `claude rm <id>`. An hour later he realized that the conversation held the reasoning behind a database migration, and he assumed it was lost.

The conversation is still there. Deleting a background session with `claude rm <id>` does not delete its transcript, the local file in which Claude Code saves the conversation. The transcript stays on disk and remains available through `claude --resume`:

```bash
claude --resume
```

With no argument, this opens the session picker. Passing the ID, as in `claude --resume <session-id>`, resumes that session directly.

Anyone who wants the data removed needs a different step. Transcripts age out under Claude Code's retention sweep rules, and `claude purge` deletes a project's transcripts and related state sooner.